On a train through the countryside, a freelance journalist named Owen asks Claude for the latest news on a company merger. The lookup worked at his desk that morning, but now it seems unavailable, and he suspects that a setting has changed. He is using web search, the Claude app feature through which supported models such as Haiku 4.5 retrieve current information from the internet. One of its limitations is that search availability may vary based on connectivity, which is a possible cause here. Owen can rule out the setting by clicking the "+" button in the lower left corner of the chat window and looking for a checkmark next to "Web search". The new Claude experience has no such toggle. He then asks again once his connection is steadier.